To see which businesses build their customers' product experiences with Claude, a reader can consult a list that Anthropic presents on its Claude partners page. In Anthropic's words, the listed businesses "use Claude to build better, faster, and safer product experiences for their customers." The name of this list is the Powered by Claude directory.